Before any new request goes out after a failed stream, a client talking to a Claude 4.5 or earlier model through the Messages API needs to keep whatever arrived intact. If three paragraphs came through before a timeout, those three paragraphs are saved; the SDKs' built-in message accumulation and error handling help here. The saved content is called the partial response, and capturing it is the first recovery step. Resuming works from the latest text block, since incomplete thinking or tool use blocks can't be salvaged. Structured outputs and strict tools are the exception, where nothing is kept and the request is resent.